**Comparison: four events that trigger a materiality prompt in `/matter-update`**

The `/matter-update` skill in Anthropic's litigation-legal plugin (repository anthropics/claude-for-legal) logs developments on a legal matter. Each matter has a `materiality` classification in its log row, and four event types oblige Claude, under the skill's instructions, to ask about it every time and to obtain an explicit answer before the user continues. The prompts differ in the reason each gives.

| Event type | Examples the skill gives | What the prompt says |
|---|---|---|
| Substantive | New facts, key document, merits ruling | Asks whether the event pushes `materiality` |
| Strategy | Posture shift, settlement offer made or received | Settlement activity often triggers reclassification |
| Risk re-assessment | Severity or likelihood changed | "Risk moved. Materiality should track." |
| Regulatory / enforcement development | Subpoena, CID, enforcement notice | Regulator action usually triggers disclosure analysis |

All four prompts display the matter's current value. The strategy prompt also states a test: reclassify if the offer, counter or acceptance moves exposure, or if it shifts the matter from contested to probable-and-estimable. The risk prompt ties the two fields together, so a change in severity or likelihood leads directly to the question "Reclassify?" The regulatory prompt points at disclosure specifically and closes with "Change?"

Whichever trigger fired, one follow-on rule applies. When the value moves to `reserved` or `disclosed` and the matter carried no reserve or disclosure before, the skill has Claude flag the event as requiring finance / audit-committee notification. That flag follows the materiality thresholds kept in `~/.claude/plugins/config/claude-for-legal/litigation-legal/CLAUDE.md`.